The fsi-strip-profile skill in Anthropic's anthropics/financial-services repository requires bullets for all body text on company profile slides, never paragraphs, with one textbox per section holding every bullet. In PptxGenJS, an array goes to `slide.addText`, and `paraSpaceAfter: 6` sets the space after each paragraph in points. A shortened form of the skill's example:

```javascript
slide.addText(
  [
    { text: 'Headquarters: Austin, Texas; Founded 2003', options: { bullet: { indent: 10 }, breakLine: true } },
    { text: 'Segments: Automotive (85%), Energy (10%), Services (5%)', options: { bullet: { indent: 10 } } }
  ],
  { x: 0.45, y: 0.95, w: 4.5, h: 2.6, fontSize: 11, fontFace: 'Arial', valign: 'top', paraSpaceAfter: 6 }
);
```